CourtListener's listing in the Claude marketplace names five groups for whom the plugin is suited: attorneys, legal researchers, journalists, academics and pro se litigants, meaning people who represent themselves in court. The listing ties these groups to a shared need, describing them as users "who need fast, reliable access to primary legal sources." The plugin connects Claude to the Free Law Project's legal research platform.